`--parameter-overrides` stays in the command when an Enterprise Frontier Safeguards (EFS) S3 storage stack is updated, because the update is a rerun of the original `aws cloudformation deploy` command. Any parameter omitted from that part keeps its previous value, even when the template file holds a different one. Three parameters need care after "Test setup" has passed. Changing `OrganizationId`, `UserProfileId` or `BucketName` (lower-case letters, digits and hyphens, with no dots) cuts off Anthropic's access to that bucket.